While pulling sequencing runs, Tomás typed a database password into his Claude Science chat and attached a raw counts spreadsheet. Now he wants to send the analysis to three colleagues in his organization and figures that a view-only link shows only the conversation and the plots.

It can show more than that. When a Claude Science chat is shared with teammates in a Team or Enterprise organization, attached files should be treated as shared too. A teammate who continues the chat keeps a copy of its messages and files. A result's **Details** can also give teammates the names of its data files and the code Claude ran in the chat, including any keys or passwords typed into it. Before selecting **Share**, Tomás should assume that both the spreadsheet and the password could reach his colleagues.